**How long can a Claude Code stream survive on pings?**

About 12.5, 22.5, or 37.5 minutes, depending on configuration. Those figures describe Claude Code connected through a Claude apps gateway with an upstream other than `provider: anthropic`, on a stream that has sent its first event, `message_start`, and then only pings while Claude thinks. The 12.5-minute case comes from the default `300000`, the 22.5-minute case from `900000`, and the 37.5-minute case from `1800000`. Each is roughly 7.5 minutes more than the configured number, which is the value of the environment variable `CLAUDE_STREAM_IDLE_TIMEOUT_MS`.